Priya runs infrastructure for a logistics company and is packaging the Claude Tag custom gateway sample (GitHub repository anthropics/claude-tag-wif-gateway-sample) as a container. She wants to know whose signed tokens the gateway trusts out of the box, and how she would widen that list.

The party that signs a token is its issuer. By default the sample accepts tokens from `https://identity.anthropic.com/agents` only. Setting the environment variable `CLAUDE_TAG_ISSUER` makes it accept a different issuer. To accept several, Priya sets `CLAUDE_TAG_ISSUERS` to a comma-separated list of every issuer she wants accepted. If both variables are set, the plural one takes precedence.

With Docker, the variable goes on the `docker run` line:

```bash
docker run -p 8000:8000 \
  -v "$PWD/config.yaml:/app/config.yaml:ro" \
  -e EXAMPLE_API_TOKEN=... \
  -e CLAUDE_TAG_ISSUERS=... \
  claude-tag-gateway-sample
```

The repository is unmaintained sample code, meant to be reviewed before any production use.